A container or virtual machine with a network allowlist is the way to limit what Claude Code's Bash sandbox doesn't cover. Run Claude Code (local mode) inside it to constrain tools and commands that operate outside the sandbox. Those include Claude's file and web tools such as Read and WebFetch, configured programs such as command hooks and local MCP servers, and shell commands that you exclude or that Claude retries unsandboxed.